Claude Cowork, as Anthropic's "Claude for Legal teams" webinar page describes it, has a specific place in a legal workflow: it handles the first-pass review. Anthropic gives the purpose of this arrangement as "so your team's time goes to the calls that actually need a lawyer". Where Cowork fits is one of three topics that the on-demand webinar lists for viewers.